**Auto mode's classifier in Code Mode**

Auto mode's classifier reviews each piece of JavaScript before it runs when Claude Code's experimental Code Mode is on. It does not review the individual tool calls that the code makes. Values computed at run time, such as a path taken from search output, are invisible to it, so keep permission rules or hooks for any call you must control. Auto mode can still prompt you for some calls, such as calls in code that you approved yourself after repeated classifier blocks.